Jun's company routes Claude Code through an LLM gateway under a custom model name. He gives Claude a ten-step migration and the task list stays empty, while a coworker on Sonnet 4.6 gets a list that fills in as work proceeds.

The list is fed by Claude Code's task-tracking tools (`TaskCreate`, `TaskGet`, `TaskUpdate`, `TaskList`, or `TodoWrite`). Claude Code provides them by default on Opus 4.7, Sonnet 4.6, Haiku 4.5, or an earlier model, and on any model in a background session or cloud session. Everywhere else they are off until the user opts in, and Claude adds nothing to the task list while working. A model ID that Claude Code doesn't recognize, like Jun's custom name, falls in that group. He can opt in at startup:

```bash
CLAUDE_CODE_ENABLE_TODO_TOOLS=1 claude
```